Voyage AI's research team works on every component of the embedding process in pursuit of quality. The components include optimizer selection, loss functions, data collection, and model architecture. Its embedding models, which turn text into numerical representations for measuring semantic similarity, resemble generative models in one respect: they rely on powerful neural networks to capture and compress semantic context.